**`ant` needs the variables, `docker compose` must not get them**

`ANTHROPIC_BASE_URL` and `ANTHROPIC_API_KEY` have opposite roles for the two commands used with a self-hosted Claude Managed Agents Compose stack. The `ant` CLI needs both in each command's environment, and without them it calls the hosted service. `docker compose` should not inherit the shell's values, because they would reach the server. An `env -u` prefix removes them, together with `ANTHROPIC_AUTH_TOKEN`.

```bash
env -u ANTHROPIC_BASE_URL -u ANTHROPIC_API_KEY -u ANTHROPIC_AUTH_TOKEN \
  docker compose up --build -d
```